About 15 percent versus about 8 percent is the gap between two placements of one text in Anthropic's tests of Claude Opus 5.6. The smaller time saving came from the system prompt. The larger came from delivering the text as a system message once a command had run slowly, which kept quality similar and raised cost a little. The text is the slow-command reminder, which asks for quicker tests, builds, and scripts.